**Why Claude starts appearing in new Slack channels after a rule is added**

Once an Owner creates a Claude Tag channel rule to attach a bundle by channel name, Claude begins joining public Slack channels that are created with, or renamed to, a matching name. A fresh thread in one of those channels is the way to test a new or edited rule. Granting access and joining are separate mechanisms, and the rule handles only the first. Claude enters a channel through an invite or an auto-join pattern, and every rule's pattern doubles as an auto-join pattern.